**We turned off "File downloads from connectors" and left Cowork in the cloud off. That stops Claude saving Microsoft 365 files, correct?**

Neither setting guarantees that. Through the Microsoft 365 connector, Claude can save a copy of a file even when "File downloads from connectors" is off. Cowork in the cloud is off by default on Claude Enterprise plans, but with it off Claude can still save a copy in another cloud environment or on the computer where Claude is running.

The ability to save originals covers some files and email attachments. It's rolling out gradually and isn't available to every organization. Any saved copy sits outside Microsoft 365.